The Decision Tree Planning phase (Skill 5) of the scientific-problem-selection workflow in Anthropic's Bio-Research plugin leaves the researcher with four deliverables: a visual decision tree, decision criteria at each branch, a schedule for Level 2 evaluations, and a protocol for course correction. The schedule follows from the phase's step of establishing a Level 1 / Level 2 rhythm. Its checkpoint reads: "Have you planned for regular strategic evaluation, not just execution?"